**Same subagent name in code and on disk (Claude Agent SDK)**

Suppose an application passes a `code-reviewer` subagent through the `agents` option of `query()`, and a subagent called `code-reviewer` is also defined in a file. The definition from code wins the name clash. File-based subagents are markdown files placed in `.claude/agents/` directories, offered as a way to define subagents without writing them programmatically. For SDK applications, programmatic definition is the recommended route.